**`Unvalidated` after version 0.3.0 of the Anthropic SDK for Rust**

`Unvalidated` lost four methods of its own in version 0.3.0 of the Anthropic SDK for Rust (2026-12-18): `field()`, `header()`, `request_id()` and `request_workspace_id()`. Headers and the request id come from `with_response()` or `raw()` instead. Several of those names reappeared with a different meaning, because the getters whose names had ended in an underscore were renamed `field()`, `header()`, `request_id()`, `fallback_from()` and `drag_from()`.